A 3D-printing service's assistant calls a custom function that simulates whether a part will warp. The simulation is slow, and the whole chat waits, because the app holds its next Claude API request until the output exists.

Async tools are an optional way to handle a slow user-defined tool, one whose schema and code the developer supplies. The application answers the call with a `tool_result` block before the tool finishes, then sends the simulation's output later.

Adopting them has a cost in code. The standard client tool loop runs each tool, formats its output and only then sends the next request, repeating while `stop_reason` is `"tool_use"`. Using async tools requires changing that loop. Since the feature is optional, an app whose tools all return quickly can keep the standard loop.